**Q: If an experimental extension sits inside the MCP organization, doesn't that make it official?**

No. SEP-2133, the Model Context Protocol (MCP) proposal created on 2025-01-21, defined official and experimental extensions as separate categories. Official extensions are maintained by MCP maintainers. Experimental extensions are also maintained within the MCP organization, but they are not yet officially accepted. They serve as an incubation pathway, where Working Groups and Interest Groups prototype and collaborate on extension ideas before formal acceptance. Being inside the MCP organization is thus not enough to make an extension official. This describes the design as accepted in SEP-2133; the current MCP specification and changelog cover later changes.